**Q: Porting a policy from another system, where I wrote `token.sub` and `request.headers`. What are the equivalents in a Workload Identity Federation `condition` on Claude Platform?**

`token.sub` becomes `claims.sub`, and `request.headers` has no counterpart. The `condition` on a federation rule is a Common Expression Language (CEL) expression with exactly one variable available, `claims`. It is a map holding the full decoded claim set of the incoming JWT, and nested objects appear as nested maps. The expression must evaluate to `true` for the matcher to pass.

This condition checks the subject's prefix and limits the `ref` claim to two branches:

```text
claims.sub.startsWith("repo:acme-corp/") && claims.ref in ["refs/heads/main", "refs/heads/release"]
```

Check ported logic carefully, because an expression that is `true` for unintended inputs widens access. Static matchers are preferable when they cover the constraint.